A data engineer at a weather service is about to point an agent at an existing Anthropic Cloud environment. First he has two questions: what network rules apply there, and what software is set to be installed.

Both answers sit under `config.cloud` in the `anthropic_beta_environment` data source of the Anthropic Terraform provider (public beta). That part of the schema has two read-only nested blocks. `networking` is the network configuration policy, and `packages` is the package manager configuration. He can output each one separately, but he cannot change either through the data source.

```hcl
variable "environment_id" {
  type = string
}

data "anthropic_beta_environment" "forecast" {
  environment_id = var.environment_id
}

output "network_policy" {
  value = data.anthropic_beta_environment.forecast.config.cloud.networking
}

output "package_config" {
  value = data.anthropic_beta_environment.forecast.config.cloud.packages
}
```